A grain cooperative's developer keeps a runbook for the inventory agents and wants one line in it recording which API version the team's terminal commands request. No script sets a version anywhere, so there is nothing to copy from the repository.

The value can be read from the request headers. Adding `--debug` to an `ant` CLI command prints the exact HTTP exchange with the Claude API to stderr. For the beta agents resource:

```bash
ant --debug beta:agents list
```

Example output includes these headers:

```text
Anthropic-Beta: managed-agents-2026-04-01
Anthropic-Version: 2026-10-21
Authorization: Bearer <REDACTED>
```

The line `Anthropic-Version: 2026-10-21` is the version header, sent without any flag asking for it. It is separate from `Anthropic-Beta`, which the CLI adds for the beta resource. Since this is example output, the runbook should record what the team's own run prints.